**Q: Token count passed my limit. Python chat loop, Claude API, no tools. What code swaps the history for a summary?**

Make one extra call with your summary prompt added as a user message, join the text blocks, and overwrite the list. The Claude Cookbook's manual compaction example (November 2025) does it this way with the Anthropic Python SDK:

```python
if total_tokens > COMPACTION_THRESHOLD:
    summary_response = client.messages.create(
        model=MODEL,
        max_tokens=4096,
        messages=messages + [{"role": "user", "content": SUMMARY_PROMPT}],
    )
    summary_text = "".join(
        block.text for block in summary_response.content if block.type == "text"
    )
    messages = [{"role": "user", "content": summary_text}]
```

Here `total_tokens` is input, cache and output tokens from the last response, `COMPACTION_THRESHOLD` is your limit, `MODEL` is your model name, and `SUMMARY_PROMPT` is your instruction for the summary. Afterward `messages` holds a single entry with the `user` role.